# Walkthrough: From Detection to Response in Charlotte AI

This walkthrough follows a batch of detections through the capabilities that the Claude Marketplace listing describes for CrowdStrike Charlotte AI, CrowdStrike's agentic security analyst. The scenario is illustrative, and each product claim is the listing's.

**Stage 1: triage.** Detections arrive and must be sorted. Charlotte AI, which the listing says was trained on elite analysts' decisions, triages them. False positives are filtered, and only what matters is surfaced. The listing adds that the product becomes smarter with each threat that is stopped.

**Stage 2: investigation.** An analyst picks up a surfaced detection and works in Charlotte AI's dynamic canvas, a workspace that fuses analyst expertise with autonomous reasoning. The analyst steers the investigation while it runs, injecting context and setting priorities in real time. This arrangement is called human-agent collaboration.

**Stage 3: reasoning over the customer's data.** For a complex investigation, Charlotte AI, powered by Claude, is said to supply advanced reasoning that pairs autonomous intelligence with an experienced responder's judgment. Each answer that the analyst receives stays grounded, per the listing, in the organization's own telemetry, detections and security policies.

**Stage 4: orchestration.** Charlotte Agentic SOAR (security orchestration, automation and response) orchestrates the agentic security workforce by combining security automation with agentic reasoning. The listing credits structured logic with ensuring consistency and control, while mission-ready agents think, decide and act in real time.